# Worked example: one end customer from ZDR application to offboarding on the Claude API

A software vendor builds on the Claude API, and Anthropic has told it that its customers ("end customers") apply directly for zero data retention (ZDR) on Covered Models. The vendor has a ZDR workspace and a 30-day retention workspace. One end customer, Northwind, applies from the enrollment link for its user profile.

**The status isn't active.** Weeks later, the vendor retrieves the profile and the data retention exemption status isn't `active`. It follows the diagnostic order. The first question is whether the application is in review, declined, or still approved; Northwind says approved. The second is whether Northwind linked the profile to the organization that Anthropic approved; it had not, and it corrects this. Had the link been right, the vendor would next have checked its prerequisites, its acceptance of the Platform Zero Data Retention terms, and that the access type is `application`. The last resort would have been asking its account team to have Anthropic check the profile.

**The status turns active.** The vendor routes Northwind's requests through the ZDR workspace and tells Northwind that ZDR applies only after this move.

**Some requests stay behind.** Northwind's staff use the product internally, and Northwind also serves Claude to its own customers. Only the internal use gets ZDR, so the vendor keeps the other requests in the 30-day retention workspace.

**The vendor ends the offer.** When it later decides to stop offering ZDR to Northwind, it informs Northwind first. After that, it moves the requests to the 30-day retention workspace.